**Timeline: Code with Claude London: Extended, 20 May 2026**

Code with Claude London: Extended was a second Anthropic event, reserved for independent developers and early-stage founders, that combined founder stories, builder deep-dives and laptops-open workshops from the company's Applied AI team.

*Before the day.* Attending in person cost nothing, but space was limited. Because so many people wanted to attend Code with Claude in person, Anthropic issued Extended invites to people who had already applied.

*On the day.* The entries below are selected from the published schedule and concentrate on the sessions led by Anthropic staff. All times are British Summer Time (BST).

- **08:00–09:30:** Check-in and breakfast.
- **09:30–09:45:** The programme opened with a community general session on the Founder stage, given by Boris Cherny, Anthropic's Head of Claude Code.
- **10:00–10:45:** Arnaud Doko was scheduled to lead the workshop "How we Claude Code."
- **11:00–11:45:** Isabella He's workshop was titled "Ship your first Managed Agent."
- **12:00–12:45:** Kevin Chen was listed for the workshop "Agents that remember."
- **15:00–15:45:** Ben Lehrburger was listed for "Agent Battle: Mine the most diamonds in 45 minutes."
- **15:45–18:00:** A closing reception ended the day.

Two activities had no fixed slot, since demos and office hours both ran all day. Attendees could drop by for a demo between sessions, whereas office hours required signing up in advance.